Funding histories, talent moves, competitors, and estimates of revenue and valuation are the areas that one Claude plugin says its users can explore. A person researching a business in a Claude conversation could look at how it was funded, what it is estimated to earn or be worth, and who competes with it. The listing making this claim is Specter's, found in the Claude marketplace.